Tool search on Claude Platform holds tool definitions outside the context window until Claude requests them. Setup has two parts: mark the tools with `defer_loading: true`, and add a tool search tool. Claude then discovers the marked tools on demand. An agent with 50 tools, for example, no longer needs all 50 schemas placed in context upfront.